**Q: My connector in Cowork can't reach its service. I figured adding the service's domain under "Add a website" would fix it, but nothing changed. Why?**

A: That list belongs to the network settings for shell commands, which Claude runs in a virtual machine (VM) when a Cowork task is on your computer. Those settings don't apply to connectors, desktop extensions or local Model Context Protocol (MCP) servers. Entering a domain in **Add a website** (individual plans) or **Additional allowed domains** (Team and Enterprise) doesn't change what any of them can reach.

One possible exception is MCP servers that a plugin adds, including the plugin's connectors. In some setups Claude might start them in the VM or contact them from it, and then the network settings do apply.